**AES-256 as the floor for stored Zoom tokens**

AES-256 is the minimum encryption recommended for Zoom OAuth tokens at rest, that is, while an app keeps them in storage. The tokens in question come from User OAuth and Device Flow, and each user's tokens are meant to be kept under that user in a database. This guidance on per-user storage and encryption appears among the key points for the auto-refresh middleware in the partner-built Zoom plugin's token-lifecycle guide, part of the anthropics/knowledge-work-plugins repository.